An insurance software team is moving its claims-summary service to Claude Fable 5.2 and can't decide where to begin. One engineer wants to copy over the thinking-depth setting they tuned for the previous model and go straight to rewriting prompts.

The first migration step is the `effort` setting. On Claude Fable 5.2, effort sets how much the model thinks, how many tool calls it makes, how long a turn takes, and how many tokens it uses. The team should set `effort` to `high` explicitly, even though `high` is this model's default on the Claude API. Then they run their evals at `medium` and `xhigh` as well.

Copying the old level is unreliable because effort levels rank the same way across Claude models while the amount of thinking at each level can differ. Three eval runs give the team results to compare on its own claims.